`/workspace/outputs` is an example of a collection directory for final deliverables in a self-hosted Claude Managed Agents sandbox (beta) whose working directory is `/workspace`. You direct the agent to such a directory by writing its full path in the agent's system prompt. The worker's file tools must be able to write there. A location inside the working directory qualifies. A location outside it is possible only with an SDK worker, after you add the directory to `allowed_roots` (TypeScript: `allowedRoots`; Go: `AllowedRoots`).